To tell an employee what to preserve without revealing damaging detail about a case, a hold notice can limit its account of the dispute or investigation to a single sentence free of prejudicial detail. It can then set out a numbered list of scope items whose preservation begins immediately. That is the structure of the default hold notice in the legal-hold skill of Anthropic's litigation-legal plugin (claude-for-legal repository). The marking at the top of the notice identifies it as an attorney-client communication:

```
[PRIVILEGED & CONFIDENTIAL — ATTORNEY-CLIENT COMMUNICATION]
```